**`suspendSseStream()` and `resumeSseStream()`**

`suspendSseStream(query)` and `resumeSseStream(query)` were added to the browser SDK of the Claude Agent SDK for TypeScript in version 0.3.304. The first closes a query's event stream and the second reopens it later. The query itself does not end in between. Both functions take the query as their argument:

```ts
suspendSseStream(query);
// later
resumeSseStream(query);
```